A journalist covering automated hiring wants an on-the-record statement from someone who compared AI models and let safety influence the decision. Emma Teng, Head of AI and Data at Braintrust, made such a statement in Anthropic's case study of the company. Braintrust is an AI-powered recruiting platform that evaluated several large language models before selecting Claude. Teng said, "Claude's ethical AI and safety-first design made it more attractive than other models." The context for her remark is the kind of work Braintrust gives the model: conducting interviews and writing job descriptions, where the team considered ethical, unbiased content crucial. The journalist should attribute the comparison to Teng and Braintrust, since it expresses a customer's judgment, and note that it appears in a case study published by Anthropic.